**How to prepare and join a session with the web Zoom Video SDK**

This procedure follows the Session Join Pattern, an example for `@zoom/videosdk` in the Zoom plugin, a partner-built Claude plugin in Anthropic's knowledge-work-plugins GitHub repository.

Gather three things first: Video SDK credentials from the Zoom Marketplace, a JWT (the signed token that authorizes the join) generated on your server, and a modern browser, meaning Chrome 80+, Firefox 75+, Safari 14+ or Edge 80+.

Next, create the client and initialize it. The client is a singleton, and initialization is called once. Before `init`, you can optionally check compatibility and stop if either the `video` or the `audio` flag is false.

```javascript
import ZoomVideo from '@zoom/videosdk';

const client = ZoomVideo.createClient();

const compatibility = ZoomVideo.checkSystemRequirements();
if (!compatibility.video || !compatibility.audio) {
  throw new Error('Browser not compatible');
}

await client.init('en-US', 'Global', { patchJsMedia: true });
```

The three arguments to `init` are the language, `dependentAssets` and an options object. In place of `'Global'`, `dependentAssets` accepts `'CDN'`, `'CN'` or a custom path. The example keeps `webrtc: true` commented out in its options, with a note to enable it for HD video.

Finally, join the session:

```javascript
await client.join(topic, signature, userName, password);
```

Here `topic` is the session name, and it must match the `tpc` value in the JWT. The `signature` is the Video SDK JWT from your server, `userName` is the display name, and `password` is optional.